A `case "agent.custom_tool_use"` branch covers custom tools only. Claude Managed Agents reports built-in tool calls as `agent.tool_use` and MCP tool calls as `agent.mcp_tool_use`, and a TypeScript streaming loop needs an extra branch that confirms them when `evaluated_permission === "ask"`. You write `approve()`: ask a person or apply your own rule, and deny when the run is unattended.

```typescript
case "agent.tool_use":
case "agent.mcp_tool_use":
  if (event.evaluated_permission === "ask") {
    await client.beta.sessions.events.send(session.id, {
      events: [{
        type: "user.tool_confirmation",
        tool_use_id: event.id,
        result: (await approve(event)) ? "allow" : "deny",
      }],
    });
  }
  break;
```